An engineer at a logistics firm is building a Claude assistant that only the firm's own dispatchers will use. The firm wants to hold the safety data itself, and the engineer begins reading about onboarding customers and checking their eligibility.

That path is the wrong one. Offering Enterprise Frontier Safeguards (EFS) to customers, in beta on Claude Platform, is for companies that serve Claude to customers and store safety data in a bucket that they or those customers hold. For your own team's work, get EFS for your internal organization instead.

A second case also leads elsewhere. Suppose a vendor does serve customers but accepted only the zero data retention (ZDR) terms and never the EFS terms. That vendor follows the User profiles guide. A user profile is an API record that lets Anthropic distinguish one customer's or application's requests from the rest.